Mei, a procurement manager, asks Claude to check the inventory system from a channel she shares with a supplier. It works in her internal channels but not here. Her own connected tools are unavailable too.

Claude Tag treats a Slack Connect channel shared with another company differently. Credentials inherited from the workspace or from the **Slack** page, which covers every paired workspace, don't reach that channel. Members' personal connectors don't reach it either. The inventory credential was added at workspace level, so it stops short of the shared channel.

What Claude does have there, once it is turned on, are connector credentials from bundles attached directly to the channel and from bundles attached specifically for Slack Connect channels. An admin could attach a bundle with the inventory credential, but Claude could then use it for anyone it answers there, including the supplier's people.